**New to this API. My spend report has IDs beginning with `chan_`. How do I find out which projects those are?**

Call Get Project Usage and read `project_name`. Get Chat Project Usage is the wrong call for `chan_` IDs. This applies to Usage and Cost Analytics API reports by project and project tag, which are in beta (header `analytics-usage-cost-2026-08-24`). The field is `projectName` in Java and PHP, and `ProjectName` in C# and Go.

Expect gaps. The name is `null` for a private project, a deleted project, or a project with no name. That empty value is `None` in Python, `nil` in Ruby, `Optional.empty()` in Java, and `""` in Go. You might not be able to match those IDs to names.